**We wrote internal plugins and skills. If I set up our marketplace in the Enterprise Admin Console, am I uploading them to Anthropic?**

You aren't. For Claude Desktop, the Enterprise Admin Console saves where your marketplaces are located and the installation settings you choose. The plugin and skill content itself remains in your own repositories or on devices, and Anthropic doesn't store it.

Keep one thing in mind about use, as opposed to storage. When Claude reads content from a plugin or skill, that text becomes part of the conversation, and the conversation goes to your inference provider, where its handling depends on which provider you use.